**Does streaming from Claude in PHP cost me the usage numbers?**

*Question:* I've held off on `createStream` because I understood that token counts only come with non-streamed responses. Our dashboard charts output tokens per request. Am I stuck?

*Answer:* You aren't. In the Anthropic PHP SDK, `MessageAccumulator` rebuilds the complete message from the stream's events, and usage is part of what it builds. Once the stream has been accumulated, the output token count sits at `$message->usage->outputTokens`:

```php
use Anthropic\Lib\Streaming\MessageAccumulator;

$accumulator = MessageAccumulator::forMessages();
foreach ($stream as $event) {
    $accumulator->accumulate($event);
}
if (!$accumulator->isComplete()) {
    throw new RuntimeException('The stream ended early');
}

$message = $accumulator->message();
echo $message->usage->outputTokens, "\n";
```

Read the figure after the `isComplete()` check, which catches a stream that ended early. The property name is camelCase: `outputTokens`.